**Finding an official MCP extension on GitHub**

To locate an official extension to the Model Context Protocol (MCP), go to the project's GitHub organization, github.com/modelcontextprotocol. Repositories there don't map one-to-one to extensions: related extensions can share a repository even when their stages (Experimental, Beta or Stable) differ. The repositories to look for are those whose names begin with `ext-`, such as `modelcontextprotocol/ext-tasks` or `modelcontextprotocol/ext-skills`.